**Briefing: Makebox, keywords and bulk edits in SEO Optimize Listing for Etsy**

**What it is.** SEO Optimize Listing for Etsy is a Claude marketplace plugin that optimizes Etsy listings for search. This briefing covers its connector and the two skills whose descriptions include work on both titles and tags.

**The connector.** Alongside its skills, the plugin includes Makebox, a connector (a link to an outside service) that connects to `mcp.makebox.ai`.

**Titles and tags for a listing.** The `write-title-and-tags` skill writes a title and 13 tags for an Etsy listing, or improves the ones it already has. Two details of its description matter. The use of MakeBox keyword data carries a condition, since it applies when the seller is signed in. The skill also shows the source of each keyword, so a seller can see where a suggested term came from. It is intended for requests for a better title, new tags or keywords.

**Titles, tags and descriptions in bulk.** When the work extends beyond a single item, `optimize-many-listings` is the relevant skill. It improves the titles, tags and descriptions of many listings in one go, and it is intended for sellers who want to optimize several listings, a section of their shop or the whole shop. Changes do not go straight to Etsy, because a preview and the seller's approval come first.